**Zero data retention on a Workspace in the Anthropic Java SDK**

Zero data retention has its own value among the Workspace settings that the Anthropic Java SDK represents. The value arrived on 2026-12-18, when version 3.25.0 extended an existing Workspace setting with one more option. The setting is named `safeguards_storage`, and the option that was added for zero data retention is `none`.